**Download File with curl on the Claude API**

Download File (`GET /v1/files/{file_id}/content`) is called on the Claude API at `api.anthropic.com` with the curl command below. It returns the content of the file whose ID is stored in `$FILE_ID`, provided a tool generated that file. The API key in `$ANTHROPIC_API_KEY` is sent as a bearer token in the `Authorization` header, and `anthropic-version` is `2026-10-21`.

```bash
curl https://api.anthropic.com/v1/files/$FILE_ID/content \
    -H 'anthropic-version: 2026-10-21' \
    -H "Authorization: Bearer $ANTHROPIC_API_KEY"
```